**The helper in Zoom's Send Raw Video example is called `RGBToYUV420`, so I assume it wants red first, then green, then blue in memory?**

Despite its name, the function expects BGR order. In the Windows Send Raw Video example of the partner-built Zoom plugin (anthropics/knowledge-work-plugins), `RGBToYUV420` assumes 3 bytes per pixel and finds each pixel at index `(y * width + x) * 3`. From there it reads blue at offset 0, green at offset 1 and red at offset 2:

```cpp
int rgbIndex = (y * width + x) * 3;
int R = rgb[rgbIndex + 2];  // BGR order
int G = rgb[rgbIndex + 1];
int B = rgb[rgbIndex + 0];
```

The example lists an RGB/BGR order mismatch as one cause of wrong-looking colors.